The "Ongoing" bar in `eval/replay.md`, the playbook-grading file of Anthropic's On-Call Kit, tells teams to track three measures: time-to-first-diagnosis, human-agreement rate and escalation rate. It also warns that a quarter with no playbook amendments doesn't mean the playbooks are perfect. In that case teams should check whether entries in lessons.md are being promoted, because the graduation path may have stalled.